**The Inference hooks settings page vanished after another owner changed something in Data and privacy. Did we lose everything?**

Your configuration is intact. The owner most likely turned off **Allow for your organization**, the organization-level switch for Claude Enterprise Inference hooks. That stops all checks and makes the settings unavailable until the switch is on again. The endpoint configuration, custom headers and signing secret are kept, just as they are when only **Enforce verdicts** is off.

Turning the switch back on does two things. It clears a tripped circuit breaker (the mechanism that halts checks after sustained failures of your AI security server), and it forces **Enforce verdicts** off. Nothing is inspected until you turn **Enforce verdicts** on yourself.